**One of my MCP server's tools returns pictures. Which image formats can my Python client pass along to Claude?**

The Anthropic Messages API accepts four image types: `image/jpeg`, `image/png`, `image/gif` and `image/webp`. The Python client in the Model Context Protocol (MCP) tutorial, docs version 2026-07-28, records them in a constant near the top of `client.py`:

```python
SUPPORTED_IMAGE_TYPES = {"image/jpeg", "image/png", "image/gif", "image/webp"}
```

When that client converts a tool result for Claude, it checks an image block's `mime_type` against this set. A match is sent as a base64 image block. An image of any other type is replaced with a placeholder text block, so the model knows something was there.